A startup making a brewery-inventory forecaster hasn't picked a cloud yet. The founders depend on Claude reasoning through multi-step forecasts before answering, and they want to know whether that narrows their options.

The feature is thinking, and its status is stable on all of these platforms:

- Claude API
- Amazon Bedrock
- Amazon Bedrock (bedrock-runtime)
- Claude Platform on AWS
- Claude Models on Google Cloud (Anthropic managed)
- Claude Models on Google Cloud (Google managed)
- Microsoft Foundry

The forecaster can use thinking on any of the seven, provided that it runs on a supported model such as `claude-opus-5-6`. Thinking is also eligible for zero data retention (ZDR). That eligibility carries an exception: restrictions apply to Covered Models.